# Questions and answers on terms in the metrics-review skill

These answers describe the metrics-review skill in Anthropic's Product Management plugin.

**What is a North Star metric?**
It is the one metric that best captures the core value a product delivers to users. The skill asks that it be value-aligned, moving as users get more value; leading, in that it predicts long-term success such as revenue and retention; actionable by the product team; and understandable to everyone in the company.

**What does one look like?**
For a marketplace, the skill suggests weekly transactions completed, and for a developer tool, weekly deployments using the tool. A content platform might use weekly engaged reading/viewing time, a SaaS platform weekly active users completing the core workflow, and a collaboration tool weekly active teams with 3+ members contributing.

**What is the Metric Scorecard?**
It is a table meant for quick scanning, with six columns: Metric, Current, Previous, Change (a plus or minus percentage), Target and Status. Status reads On track, At risk or Miss.

**What counts as a Bright Spot, and what as an Area of Concern?**
Bright Spots are metrics ahead of target, positive trends worth sustaining, and segments or features that perform strongly. Areas of Concern are metrics that miss targets or trend negatively, early warning signals, and metrics where visibility or understanding is lacking.

**Where do data problems appear?**
They go in Context and Caveats, which lists known data quality issues, events such as outages, holidays and launches that affect comparability, and metrics that ought to be tracked but are not yet.